**Does anyone know how many installs the GitHub plugin for Claude Code has? I'm curious before I add it to my setup.**

The Claude marketplace listing for the GitHub plugin showed 319,381 installs. That count belongs to the plugin that connects Claude Code to GitHub through the official GitHub MCP server and supports tasks such as creating issues, managing pull requests, reviewing code and searching repositories. Alongside the install figure, the listing included a "View source" link for the plugin's source.